**Shipping a font file next to written guidance**

For a greeting-card shop, an agent needs a few lines of style guidance and the shop's own typeface. The developer considered pasting the font into the Terraform configuration as encoded text.

That workaround is unnecessary. The Anthropic Terraform provider's `anthropic_skill` resource publishes a folder of files as a skill. Every `file` block sets `path`, the file's location inside the skill, plus exactly one of two arguments. `source` points to a file on disk and accepts binary files. `content` holds text written directly in the configuration.

```hcl
resource "anthropic_skill" "cards" {
  # other arguments omitted
  file {
    path   = "card-style/SKILL.md"
    source = "skills/card-style/SKILL.md"
  }
  file {
    path   = "card-style/shop-font.ttf"
    source = "assets/shop-font.ttf"
  }
  file {
    path    = "card-style/tone.md"
    content = "Keep verses under four lines."
  }
}
```

A block cannot set both. Terraform state stores `content` in plain text, and only a hash for a `source` file.